**Why four speed levers were dropped**

Missing the accuracy bar at every effort level disqualified running with thinking off in the Claude Cookbook's latency optimization guide for the Claude API (November 2, 2026). Three other levers were dropped for poor fit with the example agent. Because replies began with a lookup and had no initial think, Sonnet 5.5's `between_tools` had nothing to skip. Because difficulty stayed constant within a task, per-turn effort served no purpose. And because the agent was already nearly silent between tool calls, a no-commentary prompt had almost no text to cut.